**Where vaults and their credentials are managed in the Claude API**

Managing a vault, or a credential stored inside one, is done through two groups of Claude API endpoints. Requests about vaults themselves go to paths that begin with `/v1/vaults`. Requests about the credentials in a particular vault go to paths that begin with `/v1/vaults/{vault_id}/credentials`, with that vault's identifier filled in for `{vault_id}`. Both groups belong to the Vaults API, which platform.claude.com lists among the beta pages of its Claude API reference.